At a manufacturing firm that runs Claude through Microsoft Foundry, Chloe wants to check which skills are available to a new support tool. She has the Foundry resource name and its key, and isn't sure which header the key belongs in.

On Microsoft Foundry, the beta List Skills request (`GET /v1/skills`) authenticates with an `api-key` header. The hostname starts with her Foundry resource name under `services.ai.azure.com`, and the path gains an `/anthropic` prefix before `/v1/skills`:

```bash
curl https://$ANTHROPIC_FOUNDRY_RESOURCE.services.ai.azure.com/anthropic/v1/skills \
    -H 'anthropic-version: 2026-10-21' \
    -H "api-key: $ANTHROPIC_FOUNDRY_API_KEY"
```

Chloe sets `ANTHROPIC_FOUNDRY_RESOURCE` to the resource name and `ANTHROPIC_FOUNDRY_API_KEY` to its key. This differs from the direct Claude API example, which sends the key as `Authorization: Bearer` to `api.anthropic.com`; the `anthropic-version: 2026-10-21` header is the same in both.